**What kind of data comes out of Anthropic's Usage and Cost API? Is there somewhere I can eyeball it before writing code?**

It returns your organization's historical Claude API usage and cost data, at a granular level and in a form that programs can consume. For a preview, open two pages in the Claude Console: Usage at `platform.claude.com/spending/api-usage` and Cost at `platform.claude.com/spending/cost`. What the API reports is similar to what those pages display, so they give you a good feel for it. Note that this API is legacy. It is supported for Claude Console organizations, it isn't available to Claude Enterprise organizations, and new integrations should use the Usage and Cost Analytics API (beta).